**`claude-plugins-official`**

`claude-plugins-official` is the name of the official Anthropic plugin marketplace for Claude Code. An administrator enables plugin suggestions from it by adding just this name to the allowlist in managed settings:

```json
{
  "pluginSuggestionMarketplaces": ["claude-plugins-official"]
}
```

Other marketplaces also require a source declaration in `extraKnownMarketplaces` or `strictKnownMarketplaces`. This one doesn't, because its name can't be registered from anywhere except the official Anthropic source.